**`installedUpdateEnforcementEnabled` and `installedUpdateEnforcementHours`**

`installedUpdateEnforcementEnabled` and `installedUpdateEnforcementHours` arrived in Claude Desktop v3.6556.1 (2026-10-22) for third-party deployments. When `disableAutoUpdates` is set and `installedUpdateEnforcementEnabled` is `true`, Claude restarts into a version that was installed while the app was open, after the number of hours in `installedUpdateEnforcementHours`. That key accepts 1 to 72; left unset, the wait is 72 hours and the restart then comes once the app is idle. On Windows (MSIX), Claude may stay closed until someone reopens it. The release also added a "Relaunch to update" notice on macOS, Linux and Windows (MSIX installs) for devices with `disableAutoUpdates` set.